**Fields of an enabled `advisor`**

`advisor` adds an advisor model, which a Claude Managed Agents agent (beta) can consult for guidance while doing the work itself. The setting sits in the `multiagent` block next to `workflows` and `subagents`:

```json
{
  "multiagent": {
    "type": "multiagent_20261001",
    "advisor": { "type": "enabled", "model": "claude-opus-5-6" }
  }
}
```

Unlike those two settings, it has no list of agents. Whenever you send an enabled `advisor`, `model` must be included. The default is disabled, and advisor models aren't available on Amazon Bedrock.